**Questions about metrics in a hill-climb report**

These answers concern `/claude-api hillclimb`, which tunes a Claude-powered app over several rounds against a fixed eval. They refer to this `_state.json`, the file holding loop state and report configuration:

```json
{ "goal": {"target": "quality", "direction": "higher", "hold": ["pass"]},
  "best": {"round": 0, "test_score": 0.70},
  "train_ids": ["case_01"], "test_ids": ["case_02"],
  "metrics": [
    {"id": "quality", "kind": "judge"},
    {"id": "pass",    "kind": "binary", "label": "Pass"}
  ] }
```

**`quality` is listed first. Is it the headline?** No. The report headlines the first metric whose kind is `binary`, which here is `pass`. It falls back to `metrics[0]` only when the list has no binary metric.

**Then does the loop chase `pass`?** It does not. `best` is chosen against `goal`, which names the metric or perf field being optimized, the direction, and the metrics to hold. This loop raises `quality` while holding `pass`.

**What does `"round": 0` mean?** The baseline is currently the best variant, because the index starts at 0.

**Could the `metrics` list be deleted?** Yes. The file requires nothing beyond `train_ids` and `test_ids`. Supplying `metrics` or `perf_fields` overrides the report's own inference from the data.

**Where is the meaning of `quality` explained?** In `metrics.md`, a free-text markdown rubric describing each metric, which the full viewer renders. It differs from `narrative.md`, the executive summary that the model rewrites following every round and finalizes at the end.

**How can one case be followed across rounds?** Open `trajectory/scores.tsv`. Either report builder, full or lite, generates it with one column per round, and the values are per-case means of the primary metric.